**I decoded the base64 tail of `verifier_key` and it isn't valid DER. Is there a prefix? And will existing Go tlog tooling read it?**

There is a prefix. In the Access Transparency transparency log (beta, Compliance API), `verifier_key` from `GET /v1/compliance/transparency_log/keys` has the form `<origin>+<key_hash>+<base64 key>`. The base64 portion decodes to a type identifier, and the DER-encoded public key comes after it.

- For `ecdsa_p256_sha256`, the identifier is the single byte `0x02`.
- For `ml_dsa_65`, it is the byte `0xff` and then the text `axt.anthropic.com/ml-dsa-65`.

The ECDSA string works with any tlog-tiles tooling that supports ECDSA note keys, including the Go module `github.com/transparency-dev/formats`. If all you need is the DER `SubjectPublicKeyInfo`, the same entry's `public_key` field provides it in base64.